### Same tools, now async: why revisit prompt injection?

"We already reviewed our Claude Messages API tools for prompt injection last quarter. All we're changing is answering the slow ones with `status: "running"` and sending the outcome later. The tool definitions are identical, so the risk is too, right?"

The definitions stay the same, but the risk shifts. Prompt injection is possible with any tool, so your earlier review still matters. What async tools add is distance: the real `tool_result` for a call can appear much later in the conversation than the call itself. That raises the chance that someone can make fake text look like that tool's result. Review again with this gap in mind, and enforce approvals for deploys, refunds and payments in your own code.